**Strict tool use and structured outputs: one exception**

Strict tool use shares its availability with structured outputs. Both have reached general availability on Microsoft Foundry, Google Cloud Vertex AI, Amazon Bedrock, Claude Platform on AWS and the first-party Claude API. The exception depends on the organization and the model family: in a CMEK organization, Claude Fable models and Claude Mythos models cannot use either feature.